A survivor's message is never sent to Claude or stored by it, according to William Bondurant, CTO of RAINN, the Rape, Abuse & Incest National Network. Claude Code helped RAINN's engineers build the pipeline, but the redaction itself happens wholly inside RAINN's system. That pipeline strips personal details such as an address in real time and prevents messages from being logged or stored.